If your assertion callback checks a bearer token and not a client certificate, a self-hosted Claude Managed Agents server can read that token from a file and authenticate with it. The callback is the HTTP service you build for the `oauth_exchange` supplier, and its assertion is the first step toward a short-lived token for your model gateway. For a client certificate, the type is `mtls`, with `cert_file` and `key_file`. For the file-based token, the type is `bearer_file`. Either choice is written in `auth` under `inference.credentials.assertion`:

```yaml
inference:
  credentials:
    supplier: oauth_exchange
    assertion:
      url: "https://app.example.com/assertion"
      auth: { type: bearer_file, token_file: /etc/callback/token }
```